**Can I edit my details on the Account tab in Claude for Government? I don't see an edit button anywhere.**

There is no edit button because your details on the Account tab are read-only. The tab is there to show two things: who you are signed in as, and what access you have been given. It is for anyone with a Claude for Government account, whether you administer an organization or only use Claude.

When something on it is wrong, someone else has to make the correction. A wrong email address goes to the team that runs your agency's identity provider or directory. A wrong organization, role, or seat tier goes to your organization's owner, the person who manages your organization's users, seats, and settings.